Veterinary clinics that use an appointment-notes product can click a button to pay for their Claude usage from their own accounts. The first return handler accepts any request that reaches its URL, and a reviewer asks how it knows who sent the browser there.

Linked billing on Claude Platform (beta) lets a customer approve an OAuth app once, which connects their Claude organization to one of the app's user profiles. After approval, `auth.claude.com` sends the browser to the app's redirect URI, and the back end must make two checks:

- `state` must match the value stored when the approval began, which shows that the same browser came back.
- `iss` must be `https://identity.anthropic.com/users`, which shows that the callback came from Claude.

A missing value fails the check just as a mismatch does. In either case the back end stops and doesn't exchange the code.